A solo developer is writing a Python backend for a home-brewing coach and wants the lengthy brewing instructions loaded before the first hobbyist types anything. With Claude's Python SDK, cache pre-warming does this through one system prompt constant used by two calls:

```python
import anthropic

client = anthropic.Anthropic()

SYSTEM_PROMPT = [
    {
        "type": "text",
        "text": "You are a home-brewing coach...",
        "cache_control": {"type": "ephemeral"},
    }
]

# At startup
client.messages.create(
    model="claude-opus-5-6",
    max_tokens=0,
    system=SYSTEM_PROMPT,
    messages=[{"role": "user", "content": "warmup"}],
)

# For each real question
response = client.messages.create(
    model="claude-opus-5-6",
    max_tokens=1024,
    system=SYSTEM_PROMPT,
    messages=[{"role": "user", "content": "Why did my stout stop fermenting?"}],
)
```

Both calls name `claude-opus-5-6` and pass the same `SYSTEM_PROMPT`; only `max_tokens` and the user message change. The `"warmup"` text is a placeholder that is read but never answered. Because `cache_control` sits on the system block, the real request finds that prefix in the prompt cache. Thinking configuration and `output_config.effort` should match across the two calls as well.